**Telemetry to Anthropic starts on in console-managed Claude Desktop**

In a Claude Desktop 3P deployment run from the Enterprise Admin Console, the default for telemetry to Anthropic is on. An administrator who wants to review it, export audit logs, set up OpenTelemetry export or usage analytics, choose an update policy, or adjust the relaunch window and re-check interval finds all of these on one page, **Telemetry & updates**.